**Q: I want a brand-new fractions lesson with leveled worksheets. That's a job for `k12-lesson-differentiation`, since it has levels, correct?**

No. In Anthropic's k12-teacher-skills repository, a request for a new lesson that also asks for differentiated or leveled materials belongs to `k12-lesson-plan-creation`, which handles it as one package. The `k12-lesson-differentiation` skill does not create lessons from scratch. It only adapts a lesson that the teacher brings or names, turning it into versions for students below, at and above grade level.

If you already had a fractions lesson and wanted it tiered, the differentiation skill would be the right one. It has other limits as well: it is not for grading, rubrics, assessment feedback or quizzes.